**From which npm version can `betaZodTool()` take the eager streaming option directly?**

It arrived in `@anthropic-ai/sdk` 0.136.0. From that version on, both `betaZodTool()` and `betaTool()` in the Claude TypeScript tool runner (beta) accept `eager_input_streaming`, the per-tool setting that streams tool input without server buffering, as an option. On older versions, spread the helper's result and add the field:

```ts
const tool = { ...betaZodTool({...}), eager_input_streaming: true };
```

Python's tool runner passes it through the decorator:

```python
@beta_tool(eager_input_streaming=True)
```

The server stops validating that tool's input once the setting is on. `betaZodTool` and `@beta_tool` on a function with typed parameters validate before `run`, while `betaTool()` hands over whatever was parsed, so validate inside `run` there. The setting is ignored on non-streaming requests.